The CMEK attach step is the part of customer-managed encryption key setup where a Claude Platform organization on legacy zero data retention (Legacy ZDR) does three things:

- Switch the workspace to Standard data retention (30 days).
- Attach the key.
- Accept the data retention terms.

Decide on the workspace beforehand, since data retention there can't be turned off after the key is attached.